The graphing skill in Anthropic's claude-tag-data-viz plugin ends its workflow with a visual check. Claude is told to read the rendered PNG back and examine it before handing it over. The check covers four points: labels are legible, nothing overlaps, colors are distinguishable, and the story of the data is actually visible. If something falls short, the instruction is "Fix and re-render until it is right."